Dana, a data analyst, has Claude returning several JSON blocks, each wrapped in an opening and closing label she specified in her prompt. She has been copying the blocks out by hand and wants Python to do it.

The Claude Cookbook recipe "Prompting Claude for JSON mode" (March 3, 2024) supplies a helper for extracting content from XML tags:

```python
import re

def extract_between_tags(tag: str, string: str, strip: bool = False) -> list[str]:
    ext_list = re.findall(f"<{tag}>(.+?)</{tag}>", string, re.DOTALL)
    if strip:
        ext_list = [e.strip() for e in ext_list]
    return ext_list
```

Dana passes the tag name without angle brackets, followed by the text of Claude's reply. The function hands back a list holding every string found between the named opening and closing tags. The items are still strings, so each one goes through `json.loads` to become a dictionary.